**Fetch failure or signature mismatch: diagnosing a domain login to the MCP Registry**

A failure to fetch the proof record and a signature that does not match are separate problems with separate causes. The detailed error that the official Model Context Protocol (MCP) Registry (currently in preview) sends back is the thing to read. Changing keys or retrying should wait until the published proof record, the `v=MCPv1; k=...; p=...` line that states the algorithm and public key, has been checked. This order of work applies to both `mcp-publisher login dns` and `mcp-publisher login http`.